**Auto mode, bypass mode, hooks, and host approval for workflows**

Auto mode, bypass permissions mode, a `PreToolUse` hook, and host approval are the alternatives to a permission rule for starting a Claude Code dynamic workflow (a script orchestrating subagents) in `claude -p` or the Agent SDK. In auto mode the classifier reviews the Workflow tool call and can approve it. A `PreToolUse` hook approves by returning `"allow"` for the call. The host approves from the MCP tool passed to `--permission-prompt-tool` or from an Agent SDK `canUseTool` callback. In plan mode a hook's approval alone doesn't start the workflow; use a permission rule or the host's approval there.